In the advisor tool (beta), the advisor must be at least as capable as the executor, the model that it advises. Claude Fable 5.1 and Claude Mythos 5.1 don't qualify once the executor is Claude Fable 5.2 or Claude Mythos 5.2, and the request returns a 400 `invalid_request_error`. When upgrading the executor, set `model` in the advisor tool definition to `claude-fable-5-2` or `claude-mythos-5-2` in the same change. Because that edits `tools`, apply it in new conversations.